**Assumptions built into MCP tunnel renewal commands**

The certificate renewal commands for a Claude Enterprise MCP tunnel with your own certificates rest on defaults that hold unless a step says otherwise. Helm commands use `values.yaml` and the name `mcp-tunnel`. Docker Compose commands are run in the install's deployment directory. When an install was given another install name, that name replaces `mcp-tunnel` in each step and command for that install, and the substitution carries over to instructions on linked pages.